**Q: Checking my understanding of Zoom MCP permissions: searching meetings, viewing a meeting's assets and semantic search each need a different scope, correct?**

Correct. The scope table in the OAuth setup guide of the partner-built Zoom plugin (Anthropic's knowledge-work-plugins repository) assigns a separate scope, meaning an OAuth permission added to your Zoom app, to each one:

| Scope | Needed for |
|---|---|
| `ai_companion:read:search` | semantic MCP search |
| `meeting:read:search` | the `search_meetings` tool |
| `meeting:read:assets` | the `get_meeting_assets` tool |

The first is an AI Companion scope, and Zoom's label for it describes searching across Zoom Meeting, Zoom Chat and Zoom Doc and returning the most relevant results for the query. The two Meeting scopes are labelled "Search and view meetings" and "View a meeting's assets".